A pharmacy-inventory vendor has two Google Kubernetes Engine (GKE) clusters free, one on 1.34 and one on an early 1.36 build. Its developer wants stock-forecasting agents to run on whichever causes fewer surprises.

For self-hosted Claude Managed Agents, the version matters because the sandbox pods that run agent tools need GKE's Agent Sandbox add-on. The add-on's minimum is GKE 1.35.2-gke.1269000, which rules out the 1.34 cluster as it stands. The early 1.36 cluster meets that minimum, but any version before 1.36.3-gke.1767000 puts the install on the add-on's `v1alpha1` API. In that range, an automatic GKE upgrade can break the sandboxes.

For a new install of the latest release, the first step is to upgrade the chosen cluster to 1.36.3-gke.1767000 or later, if that's possible, and then turn on the add-on.